An administrator rolling out Claude Code to a data team has been pasting a note into every session that lists which servers and storage locations are delicate. She'd like those names to shape the safety checks without repeating the note.

Environment entries are the place for them. In auto mode, the Claude Code permission mode where a classifier model reviews actions instead of the user, several default block categories depend on these entries in `autoMode.environment`. Sensitive remote targets and protected infrastructure-as-code (IaC) scopes are two examples, and she can narrow them to concrete names.

Storage locations work the same way. Once a location is listed as a sensitive data location in the environment, the classifier blocks accessing it, copying data out of it, and sending data from it to an audience the entry excludes.